Shutdown hangs in Kenji's integration tests. His client stops a subscription and then waits for a closing reply that sometimes never comes.

The reply he is waiting for is `StreamEventsResult`, the final response to `events/stream` in the MCP Events extension (SEP-3415, created 2026-10-05). It is an empty result that mirrors `SubscriptionsListenResult` and holds only `resultType` and the subscription ID:

```json
{"jsonrpc":"2.0","id":1,"result":{"resultType":"complete","_meta":{"io.modelcontextprotocol/subscriptionId":1}}}
```

It exists to satisfy the JSON-RPC rule that a request gets a response, and everything meaningful arrives in the earlier notifications. On Streamable HTTP the server sends it only when the server initiates the close. On stdio, sending it is at the server's discretion. Clients MUST NOT depend on receiving it, so Kenji should finish his cleanup without waiting and accept the result if it does appear.